Confirming that a clearing account really nets to zero after swap repricing takes a fresh look at the data in TRES Finance. The subtransactions are queried again and their values aggregated again once the new fiat values have been applied. This check is the final step, titled "Verify", in the workflow of the tres-asc845-swap-reprice-skill, the skill in the TRES Finance plugin for Claude Code that reprices swap inflow legs to match outflow legs under ASC 845 (Nonmonetary Transactions).